Claude organization data exports, run by Team and Enterprise Primary Owners, omit deleted content. Messages, files, and projects that were deleted from the account will not appear in any export initiated after the deletion. The rule applies to both ways content gets removed: manual deletion by an individual user, and deletion through enterprise retention settings.